**Worked example: routing batch traffic after a move to Enterprise Frontier Safeguards**

An organization on Claude Platform has a Legacy Zero Data Retention (ZDR) arrangement and two workspaces. Workspace A has moved to Enterprise Frontier Safeguards (EFS), which lets the organization use its own storage and do its own review. Workspace B has Anthropic Human Review on, so a small team at Anthropic can review what automated safety monitoring finds. A nightly job needs the Batch API.

**Can workspace A send the batches?** No. Every EFS workspace has Anthropic Human Review off, with the organization's team handling Safety Cases in place of Anthropic's reviewers. The Batch API normally works with review off, but not for an organization with a Legacy ZDR arrangement. Moving a workspace to EFS doesn't lift that exception.

**What are the options?** The job can call the Messages API instead, or it can send its batches from workspace B, where review is on.

**What if the organization had no Legacy ZDR arrangement?** Workspace A could then use the Batch API. Anthropic would still store those batches, as it does whether Anthropic Human Review is on or off. EFS workspaces are included, and the organization's own team can't review batch requests there.

**Does automated monitoring apply to workspace A?** Automated safety monitoring checks prompts and responses for misuse in each workspace that uses EFS or Anthropic-managed storage, which includes workspace A. Workspaces on Legacy ZDR are not monitored. The check involves no human viewer and creates no `anthropic_access` event, the record that Access Transparency issues when someone at Anthropic views covered data.